**`aws configure sso --use-device-code` on an SSH host for Claude Desktop on 3P**

This command prepares a Linux or macOS SSH host when Claude Desktop on third-party (3P), version 20.12914.0 or later, is configured with AWS sign-in (IAM Identity Center) for SSH remote sessions:

```bash
aws configure sso --use-device-code
```

The user runs it in a terminal on the host with AWS CLI 2.22 or later and enters the organization's start URL and SSO region. The host needs a profile in `~/.aws/config` for the AWS account and role in the configuration, and that profile may have any name. When the configured credential kind is an AWS profile, the host's profile must have the same name.